`monitors` is a top-level key in a Claude Code plugin's manifest, introduced in version 2.1.105. It provides background monitor support for plugins. The key auto-arms, meaning that monitoring is set going automatically, at one of two moments: at session start, or when a skill is invoked. It belongs at the top level of the manifest.